Three weeks ago, an agent at a property-management software company behaved oddly while scheduling repairs. The developer only heard about it today. His agents run on self-hosted Claude Managed Agents with no automated session review so far, and he wonders whether starting now would be too late to cover that session.

It would not be too late. Risk detection, the session-review feature of self-hosted Claude Managed Agents, begins with a look backward: its first check reviews sessions from the last 28 days. A session that is 21 days old sits inside that window, whereas one from two months ago falls outside it. He should also plan for the cost of that backlog. Each review is a call to Claude Haiku 5.5, billed by the server's inference provider, and checks stop at a daily spend limit of $2,000 USD at list prices.